**The example `agent-proxy` namespace and Service**

The example Kubernetes deployment of Claude Code's self-hosted Agent Proxy (public beta) puts the proxy in a namespace of its own, `agent-proxy`, with a ServiceAccount that doesn't automount its token and a `ClusterIP` Service on port 8443. It serves runners in the same cluster. Runners outside the cluster need an internal load balancer instead of that Service. The `publishNotReadyAddresses: true` line suits one replica with a `/readyz` readiness probe.

```yaml
apiVersion: v1
kind: Namespace
metadata:
  name: agent-proxy
---
apiVersion: v1
kind: ServiceAccount
metadata:
  name: agent-proxy
  namespace: agent-proxy
automountServiceAccountToken: false
---
apiVersion: v1
kind: Service
metadata:
  name: agent-proxy
  namespace: agent-proxy
spec:
  type: ClusterIP
  publishNotReadyAddresses: true
  selector:
    app: agent-proxy
  ports:
    - port: 8443
```